**With telemetry off, when can Claude Code use a late-connecting `alwaysLoad` MCP server?**

*I have telemetry disabled in a first-party session. One MCP server marked `alwaysLoad` is slow and finishes connecting after the conversation has begun. Does it take a tool search before its tools are usable?*

On Claude Code 2.1.269 or later it doesn't. The September 11, 2026 release improved first-party sessions with telemetry disabled for exactly this case: an `alwaysLoad` MCP (Model Context Protocol) server that finishes connecting mid-conversation became usable on the next turn, without a tool-search round trip. Note the timing, which is the turn after the connection completes. This 2.1.269 improvement was specific to first-party sessions that have telemetry disabled.